# Reference: acting on `/code-review` findings in Claude Code Desktop

`/code-review` is the command to enter in the prompt box of the Claude Desktop app's Code tab when you want Claude to review your changes before a commit. Its findings are delivered into the conversation after the review is complete. In local, SSH, and WSL sessions they take the form of a **Code review** card, with findings grouped by file.

| Action | Where | Session types | What it does |
|---|---|---|---|
| **Walk through in changes** | **Code review** card | Local, SSH, WSL | Opens the diff view and steps through findings one at a time |
| **Fix this one** | At the finding's line in the diff view | Local, SSH, WSL | Acts on that single finding |
| Dismiss | At the finding's line in the diff view | Local, SSH, WSL | Dismisses that finding |
| **Apply fixes** | **Code review** card | Local, SSH, WSL | Asks Claude to fix the findings still open |
| Ask in words | Prompt box | Any session | Asks Claude to fix what the review found |

The diff view is the pane that shows code modifications file by file. During a walkthrough, a finding that falls in the current diff is displayed at its line, which is where **Fix this one** and the dismiss choice are offered. The walkthrough therefore suits deciding on findings individually, and **Apply fixes** suits handing the remaining open ones to Claude in a single click. In a cloud session, ask Claude in the prompt box to fix the findings.